The owner of a two-van moving company keeps some receipts inside Xero and others in a folder, and he wants to avoid being asked for ones he already filed. The month-end-prep skill in Anthropic's Small Business plugin checks the document first. Before the Step 5 receipts-folder scan, Claude reads `has_attachments` on each expense document above the attention threshold:

- `has_attachments = true` is marked "receipt on file (Xero)".
- `false` falls back to the folder scan, and then to asking the owner.

The field appears only when `include_line_items=true` is passed to `get_bills` and `get_invoices`. A payment made straight from the bank feed with no bill behind it, called a spend-money transaction, has no document to attach to and is treated like a QuickBooks expense with no attachment.